**Q: Where do I tell mcp-server-fhir which EHR to use?**

Edit the `"fhir"` entry in the `.mcp.json` file of Anthropic's `healthcare` plugin and add an `env` block with two variables. `FHIR_BASE_URL` is the FHIR R4 base URL of the electronic health record (EHR) system, and `FHIR_CLIENT_ID` is the SMART client ID your organization has registered with it. The entry runs node against the server's source file:

```jsonc
"fhir": {
  "command": "node",
  "args": ["${CLAUDE_PLUGIN_ROOT}/servers/fhir/src/index.mjs"],
  "env": {
    "FHIR_BASE_URL": "https://<your-fhir-r4-base>",
    "FHIR_CLIENT_ID": "<your-org's-SMART-client-id>"
  }
}
```

Because mcp-server-fhir is experimental and not validated for clinical use, it is meant to be evaluated against test or sandbox FHIR servers, and its write tools should not be aimed at a production EHR.